# Design note: one-line descriptions for four compliance activity types

An admin dashboard turns activities from the Compliance API (`GET /v1/compliance/activities`) into short sentences. This note covers four types and the Python code that renders them.

```python
CREATED = {"appeal", "oauth_app_review", "unspecified",
           "upload_hosts_request", "verified_request"}
REPLIED = CREATED - {"oauth_app_review"}

def describe(a):
    t = a.get("type")
    if t == "claude_directory_case_created":
        return f"Member opened case {a['case_id']} ({a['case_type']})"
    if t == "claude_directory_case_replied":
        return f"Member replied to case {a['case_id']} ({a['case_type']})"
    if t == "claude_enterprise_upgrade_credit_updated":
        return f"Upgrade credit and its monthly charge: {a['action']}"
    if t == "claude_file_access_failed":
        return "User denied access to a file in Claude.ai"
```

**Two sets of case types.** A Claude directory case, such as an appeal of a directory decision or a request for Verified status, is opened by a member of the organization and identified by a `case_id` like "dcas_01HX...". The creation activity has five `case_type` values. The reply activity, recorded when a member answers one of the organization's open cases, has four and does not list `oauth_app_review`. The dashboard's filter menus use `CREATED` and `REPLIED` separately for that reason.

**The credit line mentions the charge.** An organization that upgrades from the Team plan to the Enterprise plan receives a monthly usage credit, which a recurring monthly charge accompanies. The activity records an organization admin cancelling the credit or turning it back on together with that charge, so the sentence names both. The `action` is `cancelled`, `resumed` or `unspecified`.

**The file line states a denial.** `claude_file_access_failed` records that a user was refused access to a file in Claude.ai.